Code that sorts the content blocks of a Claude API response can test for beta and non-beta classes in one check. The Claude Cookbook's traditional tool calling loop does so for text and for tool requests with the Anthropic Python SDK:

```python
isinstance(block, (BetaTextBlock, TextBlock))
isinstance(block, (BetaToolUseBlock, ToolUseBlock))
```

These classes need two import paths. The names with the `Beta` prefix, along with `BetaMessageParam`, are found in `anthropic.types.beta`. The plain `TextBlock` and `ToolUseBlock` are found in `anthropic.types`.